**Q: Does the `speed` parameter control fast mode on Microsoft Foundry the same way it does in a regular Messages API request? We're planning a move from Claude Opus 5.5 to Claude Opus 5.6.**

It doesn't. On Microsoft Foundry, the deployment sets the speed instead of the `speed` parameter, so you choose by picking which deployment receives the request.

When you migrate from Claude Opus 5.5, that leaves two paths:

* **Standard speed:** use a `claude-opus-5-6` deployment.
* **Fast mode:** keep your `claude-opus-5-5-fast` deployment.

A team with both kinds of traffic could, for example, send its standard-speed work to the `claude-opus-5-6` deployment and leave the requests that need fast mode on `claude-opus-5-5-fast`.